Study Participation Data is the set of responses, survey or study metadata, account data, and participation metadata that Anthropic collects through Anthropic Interviewer, its research survey tool on consumer Claude products. For sessions completed on or after September 29, 2026, Anthropic may share this data with select third parties such as external researchers or journalists. The aim is to support open research and inform public understanding, and sharing stays consistent with the participant's choices during the session, where applicable.